**How does Claude even find out that my MCP tool has a UI? And can I check that without connecting it to Claude first?**

An MCP App is interactive UI that an MCP server renders inside a Claude conversation, and a host that supports MCP Apps finds it in two steps. First, the host reads the `_meta` object on the tool's entry in the `tools/list` response, which names a `ui://` resource. Second, it loads that resource's HTML with a `resources/read` request.

Both are ordinary JSON-RPC calls to your MCP endpoint, so you can send them yourself with `curl` against the server on your own machine, for example at `http://localhost:3000/mcp`. That confirms the server advertises the UI before any host is involved. Watching the UI render still takes a host such as the Claude desktop app.